# Writing a setup guide that survives an upgrade

Helen, a technical writer at a real estate software firm, is turning a vendor demo's setup steps into an internal guide for adding Zoom meetings to the company's mobile app. She plans one general set of instructions that every team can reuse.

The Zoom partner-built plugin in the anthropics/knowledge-work-plugins repository advises against that approach in its React Native Meeting SDK notes. According to the notes, the demo docs include version-conditional setup, for example artifact handling for versions before `6.4.5`, along with a non-Expo limitation. The notes recommend keeping integration guides version-scoped to avoid false assumptions during upgrades.

Following that advice, Helen's guide should state which version each step applies to. Steps for pre-`6.4.5` artifact handling need a label saying so, and the non-Expo limitation should appear as well, so that a team upgrading later does not treat a version-specific step as universal.